An online grocery business spins up a new microservice repository every few weeks. A weekly cron job lists the organization's repositories and rewrites the set that Claude in Slack may edit, and new services wait days to be picked up.

A wildcard entry can replace that job. In the Claude Tag API (beta, Claude Enterprise organizations only), a Bundle's write access list, `repositories`, accepts `owner/*`, where `owner` is a GitHub organization. The entry names every repository that the GitHub App reaches in that organization, and it also covers ones the app reaches later.

```json
{"repositories": ["acme/*"]}
```

The scope follows the app's installation, so a new repository is included once the installation covers it. The wildcard is taken only by the write access list, and that list can't hold both `acme/*` and an individual `acme` repository.